# Troubleshooting: surprising Claude Design entries in the compliance activity feed

These entries cover Claude Design activities returned by the Compliance API endpoint `GET /v1/compliance/activities`.

**`new_scope` is "org", but a colleague cannot open the link.** On `design_project_sharing_updated`, `new_scope` reflects only the setting stored on the project. "org" admits anyone in the project's organization where the organization's own sharing settings allow org-wide visibility. Organization-level settings can narrow who the link really admits, and changing them is not a project event, so no project activity marks such a change.

**`new_scope` holds a value other than "invited" or "org".** A project created before link sharing was restricted may report the legacy value "public". The value "invited" means the link works only for the owner and individually invited members.

**A teammate was given access, yet no sharing update was recorded.** `design_project_sharing_updated` (`DesignProjectSharingUpdated`) concerns the link alone: its audience, and whether people arriving through it may "view", "comment", or "edit" (`new_link_permission`). Look for `design_project_member_added` to see individual grants.

**An artifact was published, but other people cannot see it.** Check `is_public` on the `design_project_artifact_published` activity, which records a project's content being published as a claude.ai artifact. By default, only the person who published a new artifact can see it, and the field is false when the artifact is not publicly viewable. It is true when anyone with the link can view the artifact after the call.

**The actor on an artifact publication is not the project's owner.** Look for `design_systems_migration_id`, such as "dsmg_01HX...". When a migration run published the artifact, this field names the run, and `actor` is the member who started it, who may not own the project. Without a migration run, the field is omitted.